Two needs share one extension point in the Anthropic TypeScript SDK's beta computer toolset (`computer_toolset_20260801`): running code before and after every desktop call, and handing every call to a remote desktop. For the first, your override delegates to the base class; for the second, it skips `super` and sends the call onward itself. Approval by `confirm` has already happened at this stage, which means any input you rewrite goes unchecked. The method to override is `execute(ctx, name, input)`, and doing so offers the model every tool not turned off in `configs`.

```ts
// body of the execute override
const result = await super.execute(ctx, name, input);
// code that follows each call goes here
return result;
```